**Q: Is it true the Zapier connector gives Claude both messaging apps like WhatsApp and accounting tools like Xero?**

That is correct; both appear in the Zapier connector's listing in the Claude marketplace, under two separate job groups. The "Messages" group covers Gmail, Outlook and Mailchimp, then Slack, Teams, Telegram and Discord, and finally Twilio, SMS and WhatsApp. The "Finance and ops" group, for finance and operations, covers QuickBooks Online, Xero, Stripe, Shopify, Square and Jobber. A sample finance request the listing suggests putting to Claude is "Which QuickBooks invoices are unpaid?"